**The Claude Code chat in VS Code says it didn't finish starting, but the logs talk about "subprocess initialization". Do I have two separate problems?**

You have one problem with two wordings: a startup timeout, where the launched Claude Code process didn't report in time that it was ready. In a VS Code conversation, the error starts with `Claude Code didn’t finish starting in time`. In VS Code extension v2.1.304 through v2.1.335, the conversation's error started with `Claude Code did not finish starting`.

Three places use the other wording: the extension's output logs, the extension's sign-in screen, and Agent SDK applications. There the error starts with `Subprocess initialization did not complete within` and the time limit, then gives what Claude Code reported.